One model offering either near-instant answers or extended, step-by-step thinking that the user can see was highlighted when Anthropic announced its upgraded Anthropic Console. At the time, the company ranked it as both its newest model and its most intelligent so far. The model in question was Claude 3.7 Sonnet.